A developer might worry that a retry billed as cache reads leaves nothing cached on the new model for the rest of the conversation. The cache write does happen, so the following turn on that model is able to read the cache. What differs is the price charged for tokens that the refused request had read from its own cache. This billing-only adjustment is fallback credit, available in beta on Claude Platform with the header `fallback-credit-2026-07-01` for refused requests retried on another model.